The Claude status page changed how it measures uptime, according to an Anthropic announcement dated December 11, 2026. Anthropic said it was rolling out a calculation based on the share of requests that succeed in each five-minute window. Previously, the uptime figure was derived from posted incidents. Under the new method, the number reflects how many requests succeeded, measured five minutes at a time.